The support lead at a software company complains that a new lookup tool prints dates as long raw numbers, identifies colleagues only by cryptic codes, and lists every size of each profile picture. The engineer who wrote it asks what readable output should look like.

Anthropic's mcp-builder skill, in the anthropics/skills repository, answers this in its Python MCP Server Implementation Guide. For tool responses in Markdown, the human-readable format, the guide gives five rules:

- Use headers, lists and formatting for clarity.
- Convert timestamps to human-readable form, such as "2024-01-15 10:30:00 UTC" instead of epoch values.
- Show display names with IDs in parentheses, as in "@john.doe (U123456)".
- Omit verbose metadata, for example showing only one profile image URL rather than all sizes.
- Group related information logically.

Applied here, the support lead sees a readable date, a name with its ID, and a single image link.